The `interrupted` result does not depend on how far grading had progressed. In Claude Managed Agents (beta), `span.outcome_evaluation_end` carries `result: "interrupted"` whenever a `user.interrupt` arrives while an outcome (a rubric-graded task) is active. It is emitted if the grader was already evaluating, and also if evaluation had not started. One case is different: an interrupt sent while the session is paused at its session budget is accepted and ignored.